**The earliest date a Claude model can be retired**

"Not sooner than September 1, 2027" is the retirement entry for Claude Mythos 5.1, the model that is open only to organizations verified through Anthropic's verification programs. A date in that form gives developers a lower bound: the model is not retired before it. Anthropic makes retirement commitments for its Claude models and writes them down in the Claude Platform documentation. Anyone who needs the commitment for Claude Mythos 5.1 or for any other Claude model will find it under "Model deprecations" (https://platform.claude.com/docs/en/about-claude/model-deprecations).